A materials planner's plant has not linked its business system or its quality archive to Claude. She still needs a quote package for a replacement vendor, and she wants to know whether the same defect has happened before.

The `supplier-escape-to-alternate-source` skill in the Claude for Manufacturing plugin requires no connector and defines what happens in each gap. When the ERP (NetSuite or Infor M3) is not available, the demand picture and the vendor list come from documents or are asked for, and the package says which of the two it was. When the quality document library is not available, the recurrence check, which looks for earlier occurrences, reports "no searchable history available" and does not stay silent. The planner can see from the output that no history was searchable.